The call `GET https://api.anthropic.com/v1/user_profiles/{id}` reports a customer's link status in Claude Platform OAuth linked billing, which is in beta. An app's back end puts the customer's user profile ID (`uprof_…`) in the path and the app's client ID in `oauth_app_id`. Because the Anthropic SDK doesn't send `oauth_app_id`, the call is made over HTTP, here with cURL. `ANTHROPIC_AUTH_TOKEN` holds the access token of the app's operator service account and should be set only where cURL runs.

```bash
curl "https://api.anthropic.com/v1/user_profiles/uprof_01HV9Z?oauth_app_id=clid_01ABcDeFgHiJkLmNoPqRsTuV" \
  -H "authorization: Bearer $ANTHROPIC_AUTH_TOKEN" \
  -H "anthropic-version: 2026-10-21" \
  -H "anthropic-beta: user-profiles-search-2026-08-30"
```